**My HTTP client times out aggressively and fires the request again. With message threads, what happens if the first attempt is still being processed?**

The second attempt fails with a 400 and the `error_code` `thread_continue_in_flight`. That code means a continue request from the same response `id` hasn't finished yet, and the usual culprit is your own earlier try. It applies to message threads, the Claude API beta (`message-threads-2026-08-12` header) where a turn sends only new messages and a `previous_message_id`.

You can let the running request complete and then continue from the response `id` it returns. Alternatively, replay, which means sending the entire conversation in a new create request. The rejected duplicate never reaches the model, so it uses no tokens and doesn't alter the thread.